A nonprofit coordinator has just had Claude save her way of writing weekly updates, and Claude reported that the file was built. She wants proof that it will actually kick in on a busy Monday.

What she built is a Claude Skill, and a skill starts saving time once it has been tested. She opens a new conversation and asks for the task in her usual words, such as "draft this week's team update from these notes". Two checks follow. She looks in Claude's thinking for "Reading [her skill's name]", which shows that Claude loaded it. Then she sets the result beside the example she pasted into the skill to see whether the structure and register match.

Skills work on Free, Pro, Max, Ultra, Team and Enterprise plans when Code execution and file creation is turned on.